A missing Anthropic organization ID is enough to make your encryption key fail Anthropic's check, so put the ID on the key first, in the key policy condition, label, or tag that your key management service uses. (For Claude Platform on AWS, the key policy names the AWS account instead.) In customer-managed encryption keys (CMEK), the check runs when you click **Verify**, or **Add** if you are on Claude Enterprise.